Any claude.ai login stored on a machine is signed out when its user signs in to Claude Code with a Claude Console account and no API key, a route available from v2.1.242. To reverse that keyless sign-in, the credential it wrote has to be removed and revoked, and running `/logout` at the Claude Code prompt does both.